**Client View and Component View in the Zoom Meeting SDK for web**

A web integration of the Zoom Meeting SDK takes one of two forms, and the two are called through different code.

| | Client View | Component View |
|---|---|---|
| Delivery | CDN | npm |
| API | `ZoomMtg.*` | `ZoomMtgEmbedded.createClient()` |
| Style | callbacks | promises |

Their APIs differ, and so do their customization limitations. For that reason the Meeting SDK triage intake in the Zoom plugin (a partner-built Claude plugin in anthropics/knowledge-work-plugins) says to ask the developer explicitly which view is in use. Code that calls `ZoomMtg.*` belongs to Client View, while code that calls `ZoomMtgEmbedded.createClient()` belongs to Component View.

One check in the intake is tied to Client View. There the meeting passcode is supplied under the key name `passWord`, with a capital W, and the person triaging should confirm that the developer used that key name.

For any web issue, whichever view is involved, the intake ends by collecting more than it does for other platforms. Minimal reproduction steps and SDK logs are requested everywhere. Web cases add three items:

- the browser and the operating system
- errors shown in the console
- whether a corporate proxy or adblock is present